**Q: I've built summarization pipelines before, so I assume Nevis splits long advisor meeting transcripts into pieces before sending them to Claude. Is that how it works?**

No. Nevis, the wealth management AI platform that selected Claude Opus 4.5 and Claude Haiku 4.5, found that Claude could process an entire meeting transcript in a single request. Chunking, which means breaking a long text into smaller parts that a model handles separately, was something the other models Nevis evaluated required. Anthropic's case study describes that chunking as error-prone and says Claude's single-request handling eliminated it. This ability is listed among the reasons Nevis chose Claude, alongside lower hallucination rates and tighter instruction following in its testing.